`MessageParam::with()` in the Claude API PHP SDK for API version `2026-10-21` takes `role` as its first parameter, and it fails when given positional arguments in the earlier order of content, then role. The usual failure is `UnhandledMatchError`, and the static analyzer PHPStan gives no warning about it. When `content` is a list, or when `role` is an enum case, PHP throws a `TypeError` in its place.

```php
// Old order: throws UnhandledMatchError
MessageParam::with('Hello, Claude', 'user');
```